**Choosing what survives a push in a Claude Approvals rule**

Start from what should carry over after the diff changes. For people's approvals alone, put `seats: <condition>` under the rule's `reuse` key. For one classifier's earlier answer, put `<classifier>: <condition>` there. To cover approvals together with answers from the classifiers that the rule reads or lists under `advisory`, give a single condition: `reuse: <condition>`. To keep nothing after a push touches one of the rule's files, set the key to `false`, though a few approvals and answers can count regardless, for example when the diff returns to the version they were given on. An override drops the rule's setting with `reuse: unset`.